**How an uploaded container file appears in a Claude API response**

A file uploaded to the container is represented in a Claude Messages API response by its identifier, a string in the `file_id` field. To find it, scan the response's `content` array and check each block's `type`. The block that stands for the uploaded file has only those two fields, and its type value is `container_upload` (the `ContainerUploadBlock` object).